Tool use clearing (`clear_tool_uses_20250919`) and thinking clearing (`clear_thinking_20251015`) are the two server-side edits that make up context editing, a Claude Platform beta feature. The first targets old tool results in tool-heavy agent workflows, and the second targets thinking blocks from earlier turns. Both are applied in real time. Claude Platform states this real-time behavior as the detail accompanying the feature's zero data retention eligibility, and that eligibility carries restrictions for Covered Models.